A data team has finished a project in which Claude read from the company's cloud account. Its lead, Hana, disconnects the cloud role in the console and expects all access to end that second, yet she isn't sure what happens to credentials handed out earlier.

In Claude Tag's Federated agent access, Claude presents a signed identity token to AWS, Google Cloud, or an authorization server in a token exchange, and that system returns one of its own credentials. Removing a cloud role or authorization server makes Claude stop using it within about a minute.

A credential from an earlier exchange is separate. It stays valid with AWS, Google Cloud, or the authorization server until it expires. Hana should plan for both delays: roughly a minute before Claude stops using the role, and the remaining life of any credential already issued.